Two requests landed on Priya's list in the same week. The bakery she manages wants a trivia game about bread on its site, and her brother, who loves cars, has a birthday coming. She would like to know whether a single tool handles both jobs.

The `video-game-studio` skill, included in the Video Game Studio plugin in the Claude marketplace, names seven kinds of game in its description: platformer, racing, shooting, puzzle, quiz, card and arcade. It adds that a game can also be made "as a present or for a website."

Both of Priya's ideas appear on that list. The bread trivia is a quiz game for a website, and the birthday idea is a racing game made as a present. She can select "Add to Claude" on the plugin's claude.com page and tell Claude each game idea.